Priya had been asked to build her team's first application on Claude through Amazon Bedrock, and she was piecing together her knowledge from scattered blog posts in no particular order. She wanted one structured path from the basics to advanced topics.

The course Claude with Amazon Bedrock on Claude Academy (academy.claude.com) gives her that sequence. It opens with a course introduction containing an overview of Claude models. The sections then run in this order:

1. Working with the API
2. Prompt evaluations
3. Prompt engineering
4. Tool use
5. Retrieval Augmented Generation
6. Features of Claude
7. Model Context Protocol
8. Agents

Priya can begin with the overview of Claude models and follow the sections from her first API request through to agents.